When an MCP server ships an Agent Skill (a folder of agent instructions built around a `SKILL.md` file), every file in that folder becomes an individual resource with a URI of its own. The recommended address names the skill's location first and the file inside it second, as in `skill://git-workflow/SKILL.md`, following the pattern `skill://<skill-path>/<file-path>`. Use of the `skill://` scheme is a SHOULD-level recommendation for servers. This one-resource-per-file mapping comes from the MCP Skills Extension, SEP-2640, a Final proposal created 2026-04-23.